**Uploading a new organization-owned Plugin on the Claude Platform**

Starting a new organization-owned Plugin through the Claude Platform Organization API means uploading the files of its first version; the upload creates both the Plugin and that version. The request is `POST /v1/organizations/plugins`, and its name is Create Plugin. To look up a Plugin by ID, the caller sends `GET /v1/organizations/plugins/{plugin_id}`, the endpoint known as Get Plugin.